**Q: Building a chat widget where snappy replies matter most. Is Claude Mythos 5.2 the quick one, or should I look elsewhere in the lineup?**

Claude Mythos 5.2 is rated Moderate, and two models rank above it for speed while costing less. Claude Sonnet 5.6 is rated Fast, costs $2 input and $10 output per million tokens, and has an October 2026 knowledge cutoff. Claude Haiku 5.5 is rated Fastest, starts from $0.10 and $0.50, and has a June 2026 cutoff. Mythos 5.2 costs $8 and $40. These ratings only compare models within the current lineup. The latency your users see depends on prompt length, output length and thinking effort.